A partner overseeing a dozen companies has an hour on Monday to decide which ones need a phone call. One is 3% under its budget, another 10% under and a third 20% under.

The portfolio-monitoring skill in Anthropic's anthropics/financial-services repository sorts variances into three colours:

- **Green**: within 5% of plan.
- **Yellow**: 5-15% below plan, flagged for discussion.
- **Red**: more than 15% below plan or a covenant breach risk, needing immediate attention.

Under these thresholds, the 3% shortfall is Green, the 10% shortfall is Yellow and the 20% shortfall is Red. The Red category has two routes into it. A company that is close to its plan is still Red if it risks breaching a covenant, so the partner cannot rank the calls by percentage shortfall alone.